**`client.getAllUser()` and stream state methods in the Zoom Video SDK for web**

`client.getAllUser()` returns the participants, each with `userId`, `displayName`, `bVideoOn`, `muted` and `audio`. The Zoom plugin's troubleshooting guide prints these as a table to check participant state.

```javascript
const users = client.getAllUser();
console.table(users.map(u => ({
  userId: u.userId,
  name: u.displayName,
  videoOn: u.bVideoOn,
  muted: u.muted,
  audio: u.audio
})));
```

For the media stream's own state, the `stream` object exposes `getActiveCamera()`, `getActiveMicrophone()`, `isCapturingVideo()`, `isAudioMuted()`, `isSupportHDVideo()` and `getVideoMaxQuality()`.